**Setup binary says no to rotating the MCP tunnel token. First thing to check?**

Look at the integer in `--token-version`. In a Docker Compose deployment of MCP tunnels on Claude Platform (research preview) with programmatic access, that argument lives in the `setup` service's command, and the setup binary declines to rotate when the value is the same as before.

Open `docker-compose.yaml` and raise the number by editing the file, for example from `--token-version=1` to `--token-version=2`. Make the change there rather than on the command line, because the file is what carries the new number forward to later runs of the setup component. Once it is saved, set your Workload Identity Federation identifiers and a freshly minted identity token, then run `docker compose run --rm setup` again from `mcp-tunnel/`.